Companies working on exactly the same factory-maintenance problem got in touch about one winning project after the Built with Opus 4.7 hackathon results were announced, Anthropic reported in its June 15, 2026 article on the winners. The project in question continuously monitors factory machines and produces diagnostics and repair plans when trouble appears. It was ARIA, or Adaptive Runtime Intelligence, built by Idriss Benguezzou and Adam Hnaien.